**The default 5-minute cache and the pre-warm schedule**

The default 5-minute cache in Claude prompt caching gives no special treatment to entries written by pre-warming, the practice of sending a `max_tokens: 0` Messages API request to cache a prefix ahead of users. Such entries are subject to the TTL (time to live) like any other. Keeping one warm takes a fresh pre-warm request at least every 5 minutes. When user requests are spread further apart than that, the 1-hour cache duration is the recommended choice instead.